`APIConnectionError` in the Anthropic SDK for Ruby is a transport failure with no status, and the client counts it as retryable. `APITimeoutError` sits beneath it. It shares the `APIError` parent, which has `url`, `status`, `headers` and `body`, with `APIStatusError`. A separate type, `RetryableError`, is for middleware: raising it, or wrapping it anywhere in the `cause` chain, opts a failure into the retry loop.